Every download host that your agents' commands rely on has to be named exactly once self-hosted Claude Managed Agents runs behind its egress gateway, the `cma-egress` proxy. With that proxy on, a sandbox can't reach the internet by any other route, and the proxy itself connects only to hosts the server has listed. A wildcard pattern won't work as an entry; each one must be a full public hostname. The server setting that holds these names is `egress.allowed_hostnames`.